An executive assistant remembers that a planning meeting took place on Zoom sometime in the first week of March, but she has no exact date. She wants to find it and pull its materials before a write-up is made.

The Zoom Doc example in the partner-built Zoom plugin (Anthropic's knowledge-work-plugins repository) shows the two Zoom MCP calls for this. `search_meetings` is called with a query in `q` and a date range in `from` and `to`, with dates written in YYYY-MM-DD form:

```text
search_meetings
  q: "Q1 planning"
  from: "2026-03-01"
  to: "2026-03-06"
```

A topic and a rough week are enough to fill in those three parameters. The next call, `get_meeting_assets`, is made with `meetingId`, which takes either a meeting ID or a UUID:

```text
get_meeting_assets
  meetingId: "MEETING_ID_OR_UUID"
```

These calls gather the meeting content that then goes into a new Zoom Doc.